**Decision guide: which string belongs in a Managed Agents domain list?**

The `web_search` and `web_fetch` tools in Claude Managed Agents take an `allowed_domains` or `blocked_domains` list. One matching rule drives most choices: a listed domain matches that host and every subdomain beneath it, ignoring case.

**You want a whole site.** List `example.com`. It already covers `docs.example.com`, so no wildcard is needed, and `*.example.com` is rejected anyway. The same goes for `https://example.com` and `example.com:443`, because schemes and ports are not accepted.

**You want one subdomain.** List `docs.example.com`. Coverage runs downward only, so neither the parent `example.com` nor the sibling `api.example.com` is matched.

**The site is usually written with `www.`** That prefix gets no special treatment. `www.example.com` does not match `example.com`, whereas the bare domain matches both. Listing the two together does not break the no-duplicates rule, since they count as different domains, but repeating the same domain in one list does.

**You want part of a site.** The answer depends on the tool. A `web_fetch` domain cannot have a path, so `example.com/*` must become `example.com`. A `web_search` domain may carry a suffix like `example.com/blog`, provided the path has no spaces, `?`, `#`, or any of `$ , | ^ !`. A plain hostname is still the better choice for search, because the search provider treats path suffixes as URL patterns and not as strict host rules.

**You have many sites.** A list holds between 1 and 64 domains, each 1 to 255 characters long. Where reaching or blocking the entire parent is acceptable, one parent domain can replace several subdomain items.